**Q: Here's a scenario I worry about. A user says our Zoom pre-join check blocked them last month, and our thresholds have changed since. How would support work out why it happened?**

Log the readiness policy version with every final report. That is the advice of the probe-sdk skill in the Zoom plugin for Claude, a partner-built plugin in the anthropics/knowledge-work-plugins repository, and its stated reason is that support can then reproduce decisions. The readiness policy holds the `allow`, `warn` and `block` thresholds applied to Zoom Probe SDK results, and the skill recommends versioning it with a label such as `policy_version=2026-02`. With the report and the version logged together, support can see which policy produced that user's outcome.